**Q: Newish to Go here. My Claude agent should begin with a small output budget and get a bigger one after the first reply. What does that loop look like?**

With the Go SDK's tool runner (beta), you step the conversation with `NextMessage(ctx)` and assign to the public `Params` field between calls. Whatever you set applies to the next API request.

```go
for {
	message, err := runner.NextMessage(ctx)
	if err != nil {
		log.Fatal(err)
	}
	if message == nil {
		break // conversation complete
	}
	runner.Params.MaxTokens = 2048
}
```

Check `err` first. Then treat a `nil` message as the signal that the conversation is finished and leave the loop. The assignment does not discard the reply you just received, because the Go runner always appends the assistant message and tool results.